# Troubleshooting: Claude reads a dense chart confidently and gets it wrong

**Symptom.** You send a crowded chart to Claude through the Claude API, ask about a fine detail, and receive a sure-sounding answer that is incorrect.

**Cause.** Claude gets one view of an image, at a fixed effective resolution. If the label or the gap between two lines is too small at that resolution, prompting cannot recover it.

**What it looks like.** The Claude Cookbook zoom tool notebook, whose Python code sets the model to `claude-fable-5`, recorded repeated runs of one demonstration question: which of two lines is higher at a point where they lie roughly 8 pixels apart, beside a crossing. With no tool, the model answered with confidence and was wrong in 36 of 40 attempts, or 90%.

**What does not help.** Longer instructions and requests to look more carefully leave the resolution unchanged.

**Fix.** Give Claude a zoom tool that your application implements. Claude names a rectangle in absolute pixel coordinates:

```text
zoom(x1, y1, x2, y2)
```

Your `handle_zoom()` function crops that rectangle from the full-resolution original image, magnifies it until it fills the model's image budget, and returns it. The tool is self-contained and can be moved into any project.

**Result.** On the same demonstration question, the model with the zoom tool zoomed in several times, each crop tighter than the one before, and was right in 40 of 40 attempts, or 100%. These figures describe repeated runs of that one problem and are not benchmark scores.